Olivia finished reviewing her agency's design system in standalone Claude Design at claude.ai/design and is pleased with the colors, typography, components, and layout patterns that Claude extracted. Yet an account manager who started a new project this morning got the default look, so Olivia has been sending people hex codes again.

One step remains: making the design system available to the team. Once she's happy with it, Olivia turns on its "Published" toggle. After publishing, projects created from the Claude Design home screen in her organization use her design system in place of the default.

If Olivia can't publish, permissions may be the reason. On Team and Enterprise plans an owner may limit who can publish or set the default, and Enterprise admins can reserve publishing for specific users.